**So I pulled a week of Compliance API activities, and `claude_project_viewed` is way higher than I'd expect for our little team. Are people really opening projects that often?**

Probably not in the way the number suggests. A `claude_*_viewed` activity, such as `claude_project_viewed`, `claude_chat_viewed`, or `claude_file_viewed`, is written each time a Claude app loads that content from Anthropic's servers. It doesn't show that a person looked at anything, and repeated loads aren't deduplicated.

The web, desktop, and mobile apps load content at different moments, sometimes in the background. They can also show a cached copy without loading it, so a real view may leave no entry. Counts differ by platform for these reasons, and they don't correspond to screens viewed or messages sent.